**Restarting a Claude Code background session that lost its supervisor**

A background session that stopped for lack of a supervisor hasn't lost its conversation, because Claude Code leaves the saved conversation on disk. Attach to the session or send it a reply, and it restarts from that saved conversation. Sessions end up stopped this way when agent view, a research-preview feature opened with `claude agents`, warns on exit that they "will stop in about a minute" and that minute runs out without a new supervisor, the background service that keeps them running.